A field technician starts her morning needing two different views: first a list of every charger at one site with its present condition, then everything about the single unit she has been sent to repair. The Monta plugin for Claude has a command for each, and their names differ by one letter. The plural command lists Monta charge points with their current state, and the list can optionally be filtered by site, team or state:

```
/charge-points
```

The singular command gives a deep dive on one Monta charge point, covering its status, connectors, recent charges, statistics and logs:

```
/charge-point
```

She uses the first, filtered to her site, to see which chargers need attention, and the second for the one she is standing beside.